Priya maintains a Go service for a bike rental company. Her chat feature lets Claude look up availability, and she wrote the plumbing by hand: send a request, check whether Claude asked for a function, run it, append the result, send again. The loop has grown long and each new function adds more branching.

The Anthropic Go SDK (anthropic-sdk-go) includes tool helpers that cover both halves of this work. The `toolrunner` package defines tools, pairing each definition with the Go handler that executes it. The `BetaToolRunner`, created through `client.Beta.Messages.NewToolRunner`, then runs the conversation loop between Claude and those tools automatically until Claude produces a final response. Priya can delete her hand-written loop, pass her tools to a runner as a `[]anthropic.BetaTool` along with her request parameters, and call `RunToCompletion` on it.